**Big picture: how do files travel between my app and an agent?**

*I'm sketching an architecture on Claude Managed Agents and keep seeing two different `/mnt/session` folders.*

They are the two directions of a file bridge built on the Files API.

Inbound, from host to agent, you upload reference data and attach it to the session as a file resource. It is mounted read-only under `/mnt/session/uploads/`.

Outbound, from agent to host, the agent writes artifacts to `/mnt/session/outputs/` with its `write` or `bash` tool. The Files API captures them automatically, and you list them with the `scope_id` filter, which needs the `managed-agents-2026-04-01` beta header, then download them.

Self-hosted sandboxes differ: they have no `/mnt/session/outputs/`, so you collect deliverables yourself, and resource mounting behaves differently there too.